**Q: I'm adapting the Claude Cookbook recipe on multi-agent teams under latency pressure. Do I have to write out the full tool JSON by hand for every tool?**

No. The recipe "Multi-agent teams under latency pressure and budgets" (published September 18, 2026, in Python) defines its client-side tools, the ones your own code executes, through one small helper:

```python
def tool(name: str, description: str, properties: dict, required: list[str]) -> dict:
    schema = {"type": "object", "properties": properties, "required": required}
    return {"name": name, "description": description, "input_schema": schema}
```

You pass a name, a description, the parameter properties and the list of required parameter names, and you get back a definition with its `input_schema` filled in. The coordination tools (`send_message`, `wait_for_message`, `create_subagents`) are built with it, and so are the task tools that you add yourself.